Zero API calls are involved when the setup component for MCP tunnels on Claude Platform, a research preview, produces a fresh server certificate. The stored CA does the signing, which differs from `setup init`, where a CA is generated and registered. Destination, validity period and skip threshold are set with `--output`, `--cert-duration` and `--renew-before` respectively. The subcommand that performs this renewal is `setup renew-cert`.